**Every SSO flow redirects to an IdP, so `idp_connection_id` on `sso_login_initiated` must always be set, right?**

No. In the Claude Compliance API feed (`GET /v1/compliance/activities`), `sso_login_initiated` records a user starting an SSO sign-in flow, and its `idp_connection_id` names the identity provider (IdP) connection the user was sent to. A user isn't always sent to a single connection, though. They may, for instance, pick one on the next page, and whenever there was no single connection the field is `null` or absent. Activities recorded before the field was introduced don't have it at all. Your code should treat `idp_connection_id` as an optional string that can be `null`.